Whether you build on the Claude API, on Claude Platform on AWS or on Claude Models on Google Cloud (Anthropic managed), a Claude Managed Agents session can let its agent stay active while tool calls run. All three platforms offer this in beta, on select models. The capability to ask for is async tools, turned on for a session when it is created.